**`output_format` in Python: the argument's type decides**

`output_format` has two outcomes in the Anthropic Python SDK, v1.0 and later, depending on what is passed:

```python
output_format=Model   # Pydantic model, in parse() or stream(): works
output_format={...}   # schema dictionary: raises TypeError
```

The Pydantic form needs no change and no beta header, since the SDK sends it to the Claude API as `output_config`. A schema dictionary has to be supplied through `output_config` instead.